In an engineering Slack channel, Claude often answers questions without being tagged, yet it never does so for Rafael, a contractor. When his lead, Hannah, opens a thread with Claude about a failing build, Rafael replies "now rewrite the test," and Claude doesn't do it.

The company is on the Claude Enterprise plan with **Restrict to roles with Claude Tag access** on, and Rafael's roles don't grant the **Claude Tag in Slack** capability. Claude Tag, the Claude app in Slack, handles such a member in a set way. His messages never trigger an automatic, untagged reply. In a thread that an allowed member started, his replies reach Claude marked as coming from someone who can't use it, so Claude can read them as context but doesn't act on them.

Rafael can still post error logs as background, while Hannah makes the requests.